**Listing skills with AWS credentials**

A team that holds AWS credentials and uses Claude Platform on AWS can retrieve its list of skills by signing a curl request with SigV4. The command reads the region, access key ID, secret access key, session token and workspace ID from environment variables, sending the last two in the `x-amz-security-token` and `anthropic-workspace-id` headers.

```bash
curl https://aws-external-anthropic.$AWS_REGION.api.aws/v1/skills \
    -H 'anthropic-version: 2026-10-21' \
    --aws-sigv4 "aws:amz:$AWS_REGION:aws-external-anthropic" \
    --user "$AWS_ACCESS_KEY_ID:$AWS_SECRET_ACCESS_KEY" \
    -H "x-amz-security-token: $AWS_SESSION_TOKEN" \
    -H "anthropic-workspace-id: $ANTHROPIC_AWS_WORKSPACE_ID"
```

The endpoint behind this request is List Skills, `GET /v1/skills`.